`tool_search_tool_regex_20251119` is the `type` value that enables the regex variant of Claude Platform's tool search tool, a server-side tool through which Claude 4.5 and later models find tool definitions and load them on demand. A developer places the entry in the `tools` list of a Messages request, next to the application's own tools. Two fields are enough, `type` and `name`:

```json
{"type": "tool_search_tool_regex_20251119", "name": "tool_search_tool_regex"}
```

The BM25 variant is switched on the same way, with its own `type` and `name` values.